Fourteen tools make up one Claude plugin marketplace extension for working with local files. Four have names that begin with "read": `read_file`, `read_text_file`, `read_media_file` and `read_multiple_files`. Three begin with "list": `list_directory`, `list_directory_with_sizes` and `list_allowed_directories`. The remaining seven are `write_file`, `edit_file`, `create_directory`, `directory_tree`, `move_file`, `search_files` and `get_file_info`. Together these form the tool set of Filesystem, the extension that lets Claude interact with a user's local filesystem.